# Troubleshooting: missing or unexpected threads from List Session Threads (Amazon Bedrock)

These entries cover `GET /anthropic/v1/sessions/{session_id}/threads` in the beta Claude Managed Agents API on Amazon Bedrock.

**Symptom: the response holds fewer threads than the session has.**
Results are split into pages. Look for `next_page` in the response body. When that string is present, more threads remain, and you fetch them by sending its value in the `page` query parameter of the next request.

**Symptom: the page size is not what the client assumed.**
The endpoint has no fixed default for `limit`. A client that depends on a particular number of results per page has to send `limit` itself, with a value from 1 to 1000. Keep in mind that `limit` is a maximum per page.

**Symptom: the loop never recognizes the last page.**
Code that waits for an empty string or a special marker is checking the wrong thing. Once no results remain, `next_page` is omitted from the response, so test for the absence of the field.

**Symptom: a page number such as `page=2` was sent.**
`page` expects an opaque cursor copied from an earlier response's `next_page`. Those cursors match `^page_[A-Za-z0-9_-]+$`. Pass them back unchanged and do not try to build or decode one.

**Symptom: a "previous page" button has nothing to call.**
Pagination is forward-only. An interface that lets people go back can keep the pages that it has already loaded.

**Symptom: the newest thread is not at the top.**
The `data` array of `BetaManagedAgentsBedrockSessionThread` objects starts with the primary thread and continues with child threads in spawn order, so recently spawned children appear toward the end of the listing.